A code reviewer opens a pull request from a new contributor that adds plugin validation to a workflow file. The added line ends in `@v1`, which looks tidy, and he has to decide whether to approve it.

The line calls validate-plugins, the GitHub Action in anthropics/claude-plugins-community for validating Claude plugin marketplace repositories. Its RELEASING.md file shows the right and wrong forms:

```yaml
# Correct
- uses: anthropics/claude-plugins-community/.github/actions/validate-plugins@2b3c4d5e6f7a8b9c0d1e2f3a4b5c6d7e8f9a0b1c

# Wrong — do not ship this
- uses: anthropics/claude-plugins-community/.github/actions/validate-plugins@main
- uses: anthropics/claude-plugins-community/.github/actions/validate-plugins@v1
```

The reviewer should ask for a change. Both `@main` and `@v1` are mutable refs, names that can later point to different code, and RELEASING.md warns that a mutable ref lets anyone who can push to that repository run arbitrary code in every consumer's CI. The correct form puts a full commit SHA after the `@`.